**Highest-fidelity inputs for evaluating an app built on the Claude API?**

Production transcripts or logs. They sit at the top of the source list, ahead of bug reports, hand-written examples and synthesized cases. Start by finding out where they live, such as Datadog, a database, S3 or a logging endpoint, and whether a sample can be pulled. Conditions apply: the app's owner has to be comfortable using them, and the data has to be usable over time, meaning no retention policy will force its deletion and it holds no PII that can't be in a repo. Check both before pulling anything. If the owner isn't comfortable or no logs exist, move down the list.